Amara calculates sales per visitor for a chain of bakeries. Some shops were closed all week and recorded zero visitors, so she needs a ratio that copes when the bottom number is zero.

This is called safe division, and the SQL dialect reference of the data-context-extractor skill (data plugin, Anthropic's knowledge-work-plugins repository) lists it by warehouse. According to that reference, BigQuery's `SAFE_DIVIDE(a, b)` returns NULL instead of an error. Snowflake has `DIV0(a, b)`, which returns 0, and `DIV0NULL(a, b)`, which the reference says returns NULL. Databricks can use `TRY_DIVIDE(a, b)` or `a / NULLIF(b, 0)`. PostgreSQL/Redshift uses the `NULLIF` pattern, and MySQL does the check manually in either of two ways:

```sql
IF(b = 0, NULL, a / b)
a / NULLIF(b, 0)
```

Here `a` is Amara's sales figure and `b` is the visitor count.